**Reviewing a pull request that rebuilds a session's `tools` array from scratch. Any security trap I should look for?**

Yes, look for dropped settings. In Claude Managed Agents, the `tools` array sent to `sessions.update()` is a full replacement. If it fails to keep the toolset's `default_config` and `configs`, and each custom tool's `permission_policy`, the permission policy resets to `always_allow` and the web tools are turned back on.

A bare entry like this Python one is the warning sign on a session that had restrictions:

```python
{"type": "agent_toolset_20260401"}
```

Compare the new array with the session's current one. A safer pattern is to `GET` the session, modify the existing list and `POST` it back, which must happen while the session is `idle`.